`limits[]` in a default, overrides-only response from the Claude Rate Limits API workspace endpoint lists just the limiter types that the workspace overrides for that group. Any type left out is inherited from the organization. The example group below overrides two limiters and omits `output_tokens_per_minute`, so the organization's value for output tokens applies to the workspace.

```json
"limits": [
  { "type": "requests_per_minute", "value": 1000, "org_limit": 4000, "source": { "type": "workspace" } },
  { "type": "input_tokens_per_minute", "value": 500000, "org_limit": 10000000, "source": { "type": "workspace" } }
]
```